**Q: I'm an estate agent and my mornings are chaos. If I add the Omnicasa plugin and ask Claude what's on today, what would I actually get?**

That request is what the plugin's `daily-briefing` skill is meant for. In the Omnicasa plugin for Claude, which works with data in the Omnicasa real estate CRM, `daily-briefing` gives a real estate agent a daily briefing in two parts. The first is the agenda, grouped by property visit. The second covers tasks, both those that are due and those already overdue. The skill is intended for moments when you ask what's on today, ask what's on tomorrow, or want a morning overview.